**Delay between a tag change and reports**

Reports do not pick up a project tag change at once. After tags are changed through the Claude Admin API (beta), some hours can pass before reports reflect it. During that gap, usage that happened after the change may be listed under the previous value or under no value at all. Reports usually correct this within 1 or 2 days.